Minutes after a rollout email goes out, a senior developer replies to the whole channel asking what actually happens to the source code when he uses Claude Code, Anthropic's coding agent. The IT administrator who owns the launch needs a short, accurate answer.

Claude Code itself runs on the developer's own machine. To get responses from the model, it sends context to Anthropic's API for inference. No third-party servers sit in that path.

On training, the commitment is tied to the plan: under the Enterprise plan, code and prompts aren't used to train models. If her company is on Enterprise, the administrator can say so, and she should keep that condition in her reply. For anyone wanting more, she can link code.claude.com/docs/en/data-usage.